**How to set up a financial plan stress test in Claude with Opus 5.5**

1. **Gather the required documents.** Claude Opus 5.5 needs four kinds: tax returns, investment account statements, Social Security benefit estimates, and a monthly expense breakdown.

2. **Provide them all together.** Upload everything at once. A more complete set lets Opus 5.5 find more interactions among your tax returns, investment statements and Social Security estimates, which makes the analysis stronger. If the files already sit on your computer, Claude Desktop can read them directly from a folder, so you don't have to upload each one individually.

3. **Consider the effort level.** This step is optional. When the plan has complex, interdependent variables, raise the effort level in the model menu.

4. **Describe your situation.** You don't have to pick an analytical method. If you aren't sure which approach fits, say where you stand and what you want to understand, and Opus 5.5 identifies an approach from that context on its own. A useful prompt covers your age, target retirement age, account types and balances, incomes, monthly spending and mortgage payoff date. For instance, a 52-year-old hoping to retire at 62 might mention about $1.2M across a 401(k), Roth IRA and taxable brokerage, incomes of $185K and $95K, spending of about $8,500 a month, and a mortgage paid off in 2031, then close with: "Where does this plan break and what are the highest-leverage moves?"

5. **Get a professional review.** Opus 5.5 produces its outputs from the documents you provide. Take any strategy to a qualified financial professional, such as a fee-only financial planner or CPA, before changing your plan.